marketing-monday, the growth briefing skill in Anthropic's Small Business plugin, pulls data from connectors, which are links to tools such as PayPal, Shopify or HubSpot. When one of them fails during a run, the skill directs Claude to name the failed connector in the brief's sources line and carry on with the rest. Its stated reasoning is that "A named gap is information; a silent one looks like good news."